**`user.id` in Cowork monitoring events**

`user.id` is a standard attribute of Cowork's OpenTelemetry events (Team and Enterprise plans), described as an anonymous device or installation identifier. In a Cowork session that runs in the cloud it behaves differently: the value is random and isn't derived from the user's account or device. It can also change each time the cloud session stops running and resumes. As a result, the events of a single cloud session can carry several `user.id` values.